**Troubleshooting: an MCP tunnel install runs `mcp-proxy` and has no `tunnel-client`**

*Symptom.* You inherit a Kubernetes install of an MCP tunnel for Claude Enterprise. You expect the images `tunnel-gateway` and `tunnel-client`, but the proxy runs from `mcp-proxy`, and no tunnel client image appears anywhere.

*Likely cause.* This matches the research preview's Helm chart 2, where nothing is missing. That chart calls its proxy image `mcp-proxy` and never included a tunnel client image. The pair of `tunnel-gateway` for the proxy and `tunnel-client` is what the current release provides.

*Confirm.* Open the tunnel's page in claude.ai under **Organization settings > Tunnels**. The banner "This is a beta tunnel" marks Helm chart 2 or earlier, or the research preview's Docker Compose file.

*What not to do.* Leave the old install's chart alone. With Argo CD or `helm template`, nothing stops chart 3 from replacing it.

*Fix.* Replace the tunnel, because it can't be upgraded in place:

1. Set up a new tunnel named `mcp-tunnel-3` beside the old one. Helm deploys it to Kubernetes, and Docker Compose deploys it to a Linux host. Continue through the test tool call that both setups contain.
2. Ask an Owner to add connectors for the new domain, and ask members to connect again.
3. Once members have connected, have the old connectors removed.
4. Stop the old install, have the Owner archive the old tunnel, which is permanent, and delete the old credentials.

Until then, check that certificate renewal runs, since the old tunnel's server certificate expires after 90 days.